A platform engineer wants a report of which tools Claude calls in production. She searches span messages for `tool_use` and `mcp_tool_use`, the names she knows from API responses, and finds nothing.

In the OpenTelemetry message attributes of Claude API and Anthropic SDK spans, content blocks are converted to GenAI conventions message parts. Both `tool_use` and `server_tool_use` blocks become `tool_call` parts. When a `tool_use` block has a `toolset_name`, such as `computer`, its part includes `anthropic_toolset_name`. An `mcp_tool_use` block also becomes a `tool_call`, with `anthropic_mcp_server_name` added.

Results are converted too: `tool_result`, `mcp_tool_result` and a server tool's result block, such as `web_search_tool_result`, all become `tool_call_response` parts. Her report should count `tool_call` parts and use those two extra fields to separate toolset calls and MCP calls from the rest.